**MCP connectors and native integrations in Brand Voice, compared**

Tribe AI's Brand Voice plugin for Claude Cowork gathers a company's brand materials through two kinds of connection. MCP connectors are server connections, each reached at a URL. Native integrations are built into Claude and need no MCP connector install.

The plugin has seven MCP connectors.

| Connector | URL | What it contributes |
|---|---|---|
| Notion | `https://mcp.notion.com/mcp` | Discovery backbone and storage for output guidelines |
| Atlassian | `https://mcp.atlassian.com/v1/mcp` | Deep Confluence search and Jira context |
| Box | `https://mcp.box.com` | Cloud-stored brand docs, shared decks and style guides |
| Microsoft 365 | `https://microsoft365.mcp.claude.com/mcp` | SharePoint, OneDrive, Outlook and Teams |
| Figma | `https://mcp.figma.com/mcp` | Design systems: color, typography and design tokens |
| Gong | `https://mcp.gong.io/mcp` | Sales call transcripts and analysis |
| Granola | `https://mcp.granola.ai/mcp` | Meeting transcripts and notes |

Two platforms are native integrations. Google Drive supplies shared brand documents, style guides, marketing materials, Google Docs and Slides. Slack supplies brand discussions, channel searches, pinned brand guidelines and informal voice patterns. Both become available as tools when the user connects them in Claude Desktop or Cowork.

The two groups overlap through Notion. That connector federates across connected Google Drive, SharePoint, OneDrive, Slack and Jira, so Google Drive and Slack appear both as native integrations and among the platforms that Notion reaches. This federation is the reason the plugin's README recommends Notion as the platform to connect.